Anthropic's page for the webinar "Inside Claude for Financial Advisors" opens with a claim about how advisors use their time: most spend more of the week getting ready for client meetings and following up on them than sitting with clients. By the page's account, one client review can mean pulling from the CRM (customer relationship management system), the custodian that holds client assets, portfolio reporting, the financial plan and the last meeting's notes, and then logging every follow-up by hand.